**What a Beta badge or a missing Connect tokens section means on an MCP tunnel page**

Before adding a second cluster or host to an MCP tunnel in Claude Enterprise, open the tunnel's page in claude.ai and check it. Is the **Connect tokens** section absent? Does **Beta token** or a **Beta** badge appear? Any one of these signs marks the tunnel as a research preview tunnel. In that case, "Upgrading from research preview" is the guidance to go through before you add further installs of the tunnel stack.